**The 45 days after a model answers**

For 45 days by default, a self-hosted Claude Managed Agents server retains enough information for an administrator to link a model's reply to its session and to the people involved. This holds even when the session has already been deleted. The retained information excludes the conversation itself and consists of IDs, plus people's identifiers (possibly email addresses) if single sign-on is in use. It lives in the record that the server keeps of each model reply.